# The `deep-research` skill in Claude Code

`deep-research` is an example Claude Code skill, a `SKILL.md` file of instructions, that performs research in a forked Explore agent. Its frontmatter sets `context: fork` so that the skill runs in an isolated subagent, and `agent: Explore` so that the subagent is the built-in Explore type, whose tools are optimized for codebase exploration.

```yaml
---
name: deep-research
description: Research a topic thoroughly
context: fork
agent: Explore
---

Research $ARGUMENTS thoroughly:

1. Find relevant files using Glob and Grep
2. Read and analyze the code
3. Summarize findings with specific file references
```

The body below the frontmatter becomes the task that the agent carries out.